An administrator at an engineering consultancy is asked to find one colleague's past conversations on a workstation, and he searches in vain for a folder named after that person's sign-in. Claude Desktop on third-party (3P) doesn't organize history that way. Conversation history of the Claude tab is in `local-agent-mode-sessions/`, inside the application-data directory, and it is scoped by two values: the random device identifier stored in the `ant-did` file and the organization ID. Who is signed in to the app plays no part in the scoping. Each session consists of one `local_<uuid>.json` file plus a working directory, so those pairs are what he should look for. On his Windows machine the application-data directory is `%LOCALAPPDATA%\Claude-3p\`.